**I returned `additionalContext` from SubagentStop to pass a note to my main Claude Code session once the subagent was done. The main session never saw it. Wrong hook?**

Wrong hook, yes. Text returned by a `SubagentStop` hook, whether as `hookSpecificOutput.additionalContext` or as the `reason` with `decision: "block"`, is delivered to the subagent and keeps it running.

To add context to the parent session after a foreground subagent returns, use a `PostToolUse` hook on the `Agent` tool, which is the tool Claude uses to spawn subagents. Move your note into that hook, and reserve `SubagentStop` output for things the subagent should read.